The default tool settings of a thread's agent can be read when listing Managed Agents session threads on Amazon Bedrock. In the sample response of List Session Threads (Claude API, beta Managed Agents API), a `default_config` object contains `"enabled": true` and `"permission_policy": {"type": "always_ask"}`, and a `configs` array stands next to it. Both fields belong to one entry in the agent's `tools` array, and the `type` of that entry is `agent_toolset_20260401`.